**Q: What format do I hand to `thread.post()` in the Chat SDK × Claude Managed Agents quickstart? Does it change per platform?**

A: Give it standard markdown, whichever chat surface you are on. `thread.post()` is the Chat SDK call that the quickstart's server uses to send each agent message into the conversation, and what happens to the markdown afterwards depends on the surface. On Slack or WhatsApp, Vercel's Chat SDK converts it to that platform's own markup. On the web adapter, which this demo uses for its browser chat window, the markdown passes through, and the page code in `web/app.tsx` renders it with `react-markdown`.